Whether a Claude API tool can carry sample inputs depends on what kind of tool it is. Server tools cannot, and neither can the toolsets for computer use and browser use. A tool that you define yourself can, and so can a client tool defined by Anthropic. For those supported tools, the samples go in `input_examples` on the tool definition.